Trying out a replacement SSO application on a live domain, without showing it on the Claude sign-in page, takes three stages. First, add the new identity provider to the domain set to "Hidden at sign-in". Second, sign in from its tile in the identity provider's app dashboard to test it. Third, show it on the sign-in page and remove the old provider. The feature that lets both providers share the domain in the meantime is split domains, in beta for parent organizations enrolled in centralized management on Enterprise plans and Claude Platform.